**Q: We run Box, Ironclad, DocuSign, iManage and Definely. I believe Claude for Legal connects to all five, with Box reading from our own tenant. Is that accurate?**

It is. In Anthropic's Claude for Legal, Box reads files and folders in VDRs (virtual data rooms) and matter rooms for `corporate-legal`, from your tenant. The other four need a customer subscription. Ironclad (contract register, renewal dates, clauses) and DocuSign / DocuSign CLM (envelope status, executed contracts, CLM metadata) serve `commercial-legal`. iManage reads matter workspaces and document versions from the DMS (document management system), and Definely provides in-document drafting and defined-terms checks; both of those serve `commercial-legal` and `corporate-legal`.